A data engineer named Tomasz runs Claude Code in auto mode to refactor pipeline scripts. One afternoon a request comes back refused, with a message that begins:

```text
API Error: 400 Auto mode needs a newer version of Claude Code
```

He wants to know what it means before changing anything. The Claude API turned down the auto mode request, and there are two possible reasons. His Claude Code version may be below the minimum that the API accepts. The request may instead be missing auto mode's server-side check. The wording mentions only the version, so the second cause is easy to overlook.

Tomasz starts by updating Claude Code and restarting it. If he is on v2.1.345 or later, his gateway may be removing the server-side check from the request.